Adding a credential to a Claude Tag Bundle means stating where it goes, how it authenticates and what it is called. Those three required answers are `allowed_hosts`, `auth` and `display_name`; the name must fit on one line and be at most 255 characters. Narrowing by path is optional and uses `path_prefixes`. Together these fields form the body of the Claude API's beta Create Bundle Credential request.

```json
{
  "display_name": "Ticket API",
  "allowed_hosts": ["tickets.example.com"],
  "path_prefixes": ["/v2/"],
  "auth": {
    "type": "bearer",
    "headers": [{"name": "Authorization", "value": "Bearer sk_..."}]
  }
}
```